Users of a Claude-based application do not have to wait for a complete answer before seeing anything. The Claude Messages API can send a response piece by piece while the model is still generating it, so that the interface shows output in real time and perceived responsiveness improves. This feature is called streaming, and the mechanism that carries the incremental pieces is server-sent events.